"consult" is a component of FDE App, a Claude marketplace plugin that its listing describes as a Forward Deployed Engineer for a company. The listing says consult answers questions about the company from its saved library, with the document cited. It also advises on decisions, and it maps, plans and scopes changes, according to the same description.